**Close in meaning, but not the right paragraph**

Priya builds a question-answering tool for a freight company's dispatchers. It looks up passages in shipping reports and hands them to Claude. When a dispatcher types a container number, the tool brings back paragraphs about delays and customs in general, and the paragraph with that number is missing.

Her tool is a RAG (retrieval-augmented generation) pipeline that relies on semantic search alone. Semantic search focuses on conceptual similarity rather than exact term matching, so it doesn't always return the best results and can miss exact matches. The Claude Academy course "Building with the Claude API" addresses this by pairing semantic search with lexical search, which is classic text search for exact terms, using the BM25 algorithm. Priya keeps her semantic search, runs a BM25 search in parallel on the same question, and merges the results.